**The system message that follows tool results in a Ruby tool runner**

A single `role: :system` message placed directly after a turn's tool results is how the Anthropic Ruby SDK's beta tool runner (`client.beta.messages.tool_runner`) delivers the tool changes made during the handling of that message, with their order preserved. Two cases differ. Before any request has been made, changes come after the initial messages. When a turn ends in `pause_turn`, the runner first returns that turn unmodified, and the changes wait for the following request. The calls behind these messages are `#add_tools` and `#remove_tools`, under the `inline-tools-2026-09-15` beta.